**I assumed the entity-org-chart skill in the Juniper Square plugin for Claude only draws a diagram. Is a table out of the question?**

A table is available. The `entity-org-chart` skill in the Juniper Square plugin for Claude can produce either of two outputs. One is an org chart of the investment entities in a Juniper Square workspace, drawn as boxes and lines with ownership shown on every link and published as a Claude artifact. The other is a roll-up table of every position that a fund owns. If you want to see how the entities connect, the chart covers that, and if you want a fund's positions listed together, the roll-up table does.